Before drafting an AI impact assessment, Claude needs a plain-language account of the system: its function, the model or vendor behind it, whether that model is fine-tuned or off-the-shelf, and the kind of output it produces (text, score, classification, recommendation or action). These answers are gathered by talking with the user instead of sending a form. That exchange is the intake, Step 2 of the aia-generation skill in the ai-governance-legal plugin of Anthropic's claude-for-legal repository.